**`tool_removal` and its fallback**

`tool_removal` is a block from mid-conversation tool changes, a beta feature, that withdraws a tool. It is the way to stop Claude from calling a custom tool after that tool served an async call (one answered with `status: "running"`) on the Claude Messages API, because the definition itself has to stay in the requests. On a model without mid-conversation tool changes, reply to any new call with a `failed` result stating that the tool is gone:

```json
{
  "type": "tool_result",
  "tool_use_id": "toolu_03",
  "content": "run_tests is no longer available.",
  "status": "failed"
}
```